# Trade-off analysis: adding Resumable Messages to an agent that uses strict tools

An agent on the Claude API runs `claude-fable-5-2` with a strict tool and an output format. The team is weighing Resumable Messages, which continues a stopped turn through a resumption token.

**Eligibility.** The model qualifies. The supported set also includes `claude-fable-5`, `claude-fable-5-1`, `claude-mythos-5`, `claude-mythos-5-1`, `claude-mythos-5-2`, `claude-opus-4-8`, `claude-opus-5`, `claude-opus-5-5`, `claude-opus-5-6`, `claude-sonnet-5`, `claude-sonnet-5-5`, `claude-sonnet-5-6` and `claude-haiku-5-5`. Besides the Claude API, the feature runs on Claude Platform on AWS, Microsoft Foundry, Amazon Bedrock (not AWS GovCloud), and both the Anthropic managed and Google managed forms of Claude Models on Google Cloud. Cloud platform requests also need the beta header.

**Cost one: beta status.** The header is `resumption-2026-10-08`. Use falls under the team's agreement with Anthropic, such as the Commercial Terms of Service, plus the Beta Services section of the Service Specific Terms.

**Cost two: fewer pause points.** A strict tool or an output format confines pauses to the moment directly after a server tool call or result. The same restriction covers models that can't continue an incomplete block and some requests with `stop_sequences`.

**Cost three: a mostly frozen request.** Removing the strict tool mid-turn isn't a general workaround. Apart from the appended blocks, the token and a short list of changeable fields such as `max_tokens`, a resuming request keeps every field, the beta headers, the user profile and the complete blocks the same. The exceptions are the latest `container` ID and the changes defined for other features and for refusals and fallback.

**Cost four: revisiting stop handling.** Once a request enables Resumable Messages, its rules override the steps that other features give for the same stop.